**I assumed the Java program in "Build an async tool loop" would be fuller than the short Python loop, so I planned to port features from it. Worth doing?**

There's nothing extra to port for the known gaps. The tutorial's programs for async tools on the Claude Messages API leave out the same things as Anthropic's sample Python async tool loop:

- progress updates from calls that are still running
- user messages after the first one
- recovery from requests that still fail after the SDK's retries
- the cases for server tools, the MCP connector and programmatic tool calling
- settings such as `thinking` and `fallbacks`

They also skip a step that the sample Python loop has: answering with a `failed` result when your own quick tool fails or a slow tool can't start.